A clinic's office manager wants to look over an appointments table, but she has no database linked to her session and no export on her laptop. All she has is a list of the table's columns from an email. The `/explore-data` skill, from the data plugin in Anthropic's knowledge-work-plugins repository, covers this case. When neither a data warehouse connection nor a file is available, it tells Claude to ask the user either for a table name, with their warehouse connected, or for a file upload. If the user instead describes a table schema, meaning the table's columns and layout, Claude is to give guidance on which profiling queries to run. With her column list pasted in, she can receive that guidance and run the queries herself or pass them to whoever has database access.